A fleet administrator at an energy company is drafting the winter patch schedule. Some laptops run old builds of the desktop app, and his team installs the coding tool by hand on several remote servers that developers reach over SSH.

Both belong on the schedule if staff use Auto mode in Claude Desktop on 3P with Microsoft Foundry as the third-party inference provider. Auto mode has a safety check review Claude's actions, and Claude Code's built-in version of that check ends on February 16, 2027, at 10 AM Pacific Time (18:00 UTC). After that, turns in Auto mode can fail on Claude Desktop versions earlier than 19.9903.1.

He should update Claude Desktop to 19.9903.1 or later on every device before the check ends. Order matters too: because his team installs Claude Code on the SSH hosts itself, those hosts should be updated first.